**Q: My understanding is that once Claude is connected to Taokeh, I can ask for last quarter's profit and loss or a list of who owes us money, and the numbers come from our actual books. Is that right?**

Yes. The Taokeh connector, which links Claude to one company in the Taokeh accounting software, lets you ask about sales, cash, who owes you money, stock, expenses, payroll, or the profit and loss for any period. Last quarter qualifies, since any period can be requested. According to Taokeh's listing in the Claude marketplace, "The figures come straight from the ledger," meaning the books that your company keeps in Taokeh.